Changing a photo's angle or state, or putting a product into an avatar's hands, starts with passing each photo as its own `--reference-image`. The prompt then calls them `@Image1` and `@Image2` instead of describing them at length. In the example below, the result is a 9:16 image at 2K resolution saved to `~/output.png`:

```bash
quickdesign image generate \
  --model nano-banana-2 \
  --reference-image ~/path/to/avatar.jpg \
  --reference-image ~/path/to/product.jpg \
  --aspect-ratio 9:16 --resolution 2K \
  -p "@Image1 holds a product matching @Image2 exactly. ..." \
  -o ~/output.png --wait
```

This is the QuickDesign CLI's image-edit command, running the Nano Banana 2 model.